`ExpiresInSeconds` counts whole seconds, starting from the upload of a file to the Claude Files API. The property belongs to `FileUploadParams` in the Anthropic C# SDK (12.41.0 or later, no beta header). Its smallest accepted value is 3,600, which is 1 hour, and its largest is 7,776,000, which is 90 days. A value of 43,200 falls inside that range and makes the file expire 12 hours after it was uploaded. The expiry can't be changed later.

```csharp
FileMetadata notes = await client.Files.Upload(new FileUploadParams
{
    File = File.OpenRead("notes.pdf"),
    ExpiresInSeconds = 43200,
});
```